**Auditing with the Claude Tag API**

Auditing is the Claude Tag API task that answers two questions about Claude in Slack: which settings apply, and where does each come from? The API is in beta for Claude Enterprise organizations. Settings live at three levels, namely the organization's Slack defaults in claude.ai, each workspace, and each channel. No single rule covers all of them, since every setting has values, limits, and an inheritance rule of its own.